Three requirements steer an organization away from Claude Platform on AWS, which Anthropic operates: a FedRAMP High requirement, a need for AWS to be the only data processor, or a need for Claude to be operated by AWS. Each points to a service where AWS is the operating party and all of the infrastructure is under AWS control. That service is Claude in Amazon Bedrock.